At a ski resort, the assistant that answers lift-pass questions got new instructions on Monday. By Wednesday its evaluation results in production are failing, and the on-call developer is tempted to patch the wording live until the scores recover.

A rollback plan gives a better first move. The instructions are an Agent Skill (`SKILL.md` plus bundled files) used through the Claude API. When a new Skill version fails evaluations in production, the team should revert immediately to the last known-good version.

This works only if the previous version was maintained as a fallback, so the resort keeps it available whenever it promotes a new one. With production pinned to a specific `version`, the developer sets the pin back to the earlier one. The repaired version then returns as a fresh deployment, with a full security review and the full evaluation suite.